# Worked example: Claude Tag and a billing system in a private finance channel

A finance group uses Claude Tag, which makes Claude a channel member that the group addresses as `@Claude`. The group works in a private channel, and its billing system has been connected to that channel alone. Connecting a tool to one private channel works the same way as connecting a tool to a public channel.

**Before the first task.** One member wants to know what Claude can reach, so she posts:

```
@Claude what can you access from this channel?
```

Any member can ask this before starting a sensitive task.

**Who can have Claude use the billing system.** Only members of the finance channel can. A colleague who is not in the channel has no way to direct Claude to that tool.

**What Claude can do in it.** Claude works through an account created for it, and it can do only what that account is allowed to do. The account is kept to the least access the work needs, so a request that goes beyond its permissions is something Claude cannot carry out.

**What each member can see.** Anything Claude's billing account can read is available to every member of the channel through Claude. Adding a person to the channel therefore gives that person this reach too. The member list is the access list, and the group keeps it tight.

**Looking back at the activity.** When someone later wants to know what happened in the billing system, the system's own log shows what Claude did and when, because Claude acted under its own account.